Reading Claude's text as a stream takes two steps, per the evaluation set in the Claude Cookbook RAG (retrieval augmented generation) guide dated July 2, 2024, which works with Claude through the `anthropic` library for Python. The text itself comes from looping over an attribute of the stream, `stream.text_stream`:

```python
for chunk in stream.text_stream:
    print(chunk)
```

The step that precedes this loop is a call to `client.messages.stream()`.